Organization settings > Roles is where a Claude Enterprise organization manages its custom roles, the permission sets that define which features members can access. Custom roles are available to organizations on the Enterprise plan. Owners and Primary Owners can work in this area, and so can any member whose custom role has the Identity & Access permission set to "Can manage."